Priya runs the platform team at a logistics company, and she keeps a spreadsheet of how much Claude traffic her organization is allowed to send. Someone copies the numbers in by hand, and she is never sure that they are still right.

The Claude API has an endpoint that answers the question directly. List Organization Rate Limits, called as `GET /v1/organizations/rate_limits`, lists the Messages API rate limits for your organization. Priya can have a script call it and fill the sheet from the response instead of from memory:

```bash
curl https://api.anthropic.com/v1/organizations/rate_limits \
    -H 'anthropic-version: 2026-10-21' \
    -H "Authorization: Bearer $ANTHROPIC_API_KEY"
```

The limits arrive in the `data` array of the response. With no query parameters, every entry for the organization comes back in a single page.